**`max_tokens` when moving non-thinking workloads to Claude Sonnet 5**

The `max_tokens` parameter in the Claude API is a hard limit on total output, counting thinking and response text together. Claude Sonnet 5 runs adaptive thinking by default, so workloads that ran without thinking on Claude Sonnet 4.6 should have this limit revisited. For those workloads, it is recommended to try thinking on with lower levels of the effort parameter, the setting that tunes intelligence against token spend.